An on-call engineer at a game studio notices a burst of Claude requests overnight and wants to know which of the studio's automated jobs sent them. Had all the jobs shared one API key, there would be no separate trail for each job.

The studio's jobs use Workload Identity Federation (WIF) on the Claude Platform, where each workload can have its own service account with its own identity, roles and audit trail. Under WIF, a workload presents a signed OIDC token and receives a short-lived access token in return. Every such exchange, and every request, is recorded against that workload's service account in the organization's audit logs. The engineer can open the audit logs and see which service account the overnight activity was recorded against.